The engineer at a veterinary clinic chain is creating the storage bucket that a Claude-based appointment assistant vendor asked for. Her laptop's AWS profile defaults to a European region, and Terraform halts before building anything.

That stop is a built-in check in `customer-bucket-setup.tf`, the Terraform file that sets up a customer-held Amazon S3 bucket for Enterprise Frontier Safeguards (EFS) on Claude Platform. The apply ends with nothing changed whenever the AWS provider's region differs from the `region` variable. She sets `AWS_REGION` and `region` to the same value: the region of the earlier apply or, on a first apply, the region in the Claude Console's command. Without a Console command, `us-east-1` is the region Anthropic recommends.

```bash
AWS_REGION=us-east-1 terraform apply -var "bucket_name=<bucket name>" \
  -var "organization_id=<organization id>" -var "region=us-east-1"
```

Because the vendor supplied the organization id, she also adds `-var "user_profile_id=<her user profile ID>"`.